A tech lead estimating a refactor wants to know how much plumbing disappears once specialist agents are absorbed into the main one, beyond the prompt files themselves.

The single loop plan in the support-desk example of Anthropic's single-agent-loop-kit repository ("as-tool" run, audited 2026-10-09) calls this plumbing glue: routers, classifiers, planners and context passing. It lists what goes away as subagents fold:

- The `delegate` tool, its agent enum and its dispatch in `app/orchestrator.py`.
- The brief the router writes for each specialist, and the summary stitching in `router.md:25`.
- `run_subagent`, once nothing but diagnostics calls it.
- Per-agent tool ownership, namely `TOOLS_BY_AGENT` and the `declared` check; three agents each wrap `get_order`.
- Ordering rules that exist only to pass context between agents (`router.md:17`, `shipping.md:3-4`).

The handoff to the insurer's claims agent, `handoff_to_claims` and `ClaimsSession`, stays.